**Why Claude Sonnet 5.6 might mention its own speed**

When Claude Sonnet 5.6 refers to how fast it writes, or repeats text about its speed that you never sent, the origin is a brief note that the Claude API inserts into the system prompt. That note states the model's approximate writing speed. Leaving out the system prompt doesn't avoid it, and the API offers no request parameter to switch it off. For accounting, the text is free of charge but still takes up room in the context window and counts against a task budget if you use one.